**Q: New to this. My Programmatic Tool Calling trace has some IDs starting with `srvtoolu_` and others with `toolu_`. Which is which?**

They mark two different things. Programmatic Tool Calling (PTC) on the Claude API lets Claude write code that calls tools in the code execution environment. In the Claude Cookbook traces (November 24, 2025, claude-sonnet-4-6), the code that Claude wrote appears as a Server Tool Use block whose ID begins with `srvtoolu_` and whose caller is "direct", for example `srvtoolu_015GTpFmCbd2JPAQLAioB4Qb`. The tool calls made by that code appear as Tool Use blocks whose IDs begin with `toolu_` and whose caller is "code execution environment", for example `toolu_01EaaJ3SikeniibPsEdAqXo8` for a `get_custom_budget` call.